Reviewing a pod spec for a laundromat's machine-availability texter, an engineer notices it mounts only the single socket file used to reach the node's Idira agent. It passes testing, yet it should change before launch.

In the Kubernetes setup for Idira Secure Workload Access (SWA) with Claude's Workload Identity Federation, a spiffe-helper sidecar reaches the SWA Agent at `/tmp/swa-agent/public/api.sock`. From there it fetches the JWT-SVID, the short-lived identity token that gets exchanged for an Anthropic access token.

Give the sidecar a `hostPath` volume for the directory `/tmp/swa-agent/public`, mounted at that same path inside the container. Choose the directory and not the `api.sock` file: a directory mount continues to work after the SWA Agent restarts.